**Bug reports need a description, and workflows need an explicit phrase**

A bug report can't be submitted from Claude Code 2.1.178 without a description, and text from a model refusal is no longer taken as the GitHub issue title; both rules apply to the `/bug` command. In the same version, merely mentioning the word "workflow" in a prompt stopped acting as a trigger. An explicit phrase such as "workflow:" or "run a workflow" is what now activates the workflow prompt keyword.